**How to page through all organization webhook endpoints in the Claude API**

The beta operation `GET /v1/organizations/webhooks` returns endpoints a page at a time, using cursors. A cursor is an endpoint ID that marks your position in the list. Send `anthropic-beta: webhooks-2026-10-07` on each page request, because any call without that header returns `404`.

1. **Choose a page size.** The `limit` query parameter accepts values from `0` to `100`. Omitting it gives the default of `0`, which means 20 items, not an empty page.
2. **Choose a direction.** Results are sorted by `created_at`. The default `order` is `desc`, newest first; `asc` starts with the oldest.
3. **Fetch the first page.**

```bash
curl "https://api.anthropic.com/v1/organizations/webhooks?limit=100&order=asc" \
    -H 'anthropic-beta: webhooks-2026-10-07' \
    -H "Authorization: Bearer $ANTHROPIC_API_KEY"
```

4. **Read the response.** The endpoints are in `data`, an array of `BetaOrganizationWebhookEndpoint` objects. Beside it are the boolean `has_more` and the fields `first_id` and `last_id`, which are the first and last IDs in `data`. Both ID fields are optional and can be null.
5. **Continue while `has_more` is `true`.** Store `last_id` in `LAST_ID` and pass it as `after_id`, which returns the page immediately after that endpoint.

```bash
curl "https://api.anthropic.com/v1/organizations/webhooks?limit=100&order=asc&after_id=$LAST_ID" \
    -H 'anthropic-beta: webhooks-2026-10-07' \
    -H "Authorization: Bearer $ANTHROPIC_API_KEY"
```

6. **Stop when `has_more` is `false`.** No further endpoints follow the page in list order.